`resources` is an optional array in the body of `POST /v1/deployments`, the beta Claude API call that creates a Managed Agents deployment. Its entries are mounted into the container of each session created from the deployment, and the array can hold at most 500 of them. Every entry has one of three types: `github_repository` for a GitHub repository, `file` for a file uploaded via the Files API, or `memory_store` for a memory store.

```json
"resources": [
  {"type": "github_repository", "url": "https://github.com/example-org/example-repo"},
  {"type": "file", "file_id": "<file_id>"},
  {"type": "memory_store", "memory_store_id": "memstore_example1"}
]
```